**Why not put everything in one huge SKILL.md?**

*I assumed an Agent Skill lives off to the side somewhere and costs nothing, so mine has grown to about 2,000 lines. Is there a downside in Claude Code?*

There are two. Skills don't get separate space: they share Claude's context window with your conversation. When Claude activates a skill, the contents of its SKILL.md are loaded into context, so a 2,000-line file occupies a lot of that window. A file that long is also a chore to maintain.

The usual fix is to keep only the essential instructions in SKILL.md and move detailed reference material into separate files that Claude reads when it needs them.